`clinical-trial-forecast/prompts/trial_checklist_condense.md` is a prompt file in the Clinical Trial Forecast skill, part of the anthropics/life-sciences GitHub repository. It instructs Claude to condense the item-level analysis of a single trial into two things: that trial's analysis document and its trial card. The file is a template, with five placeholders: `{{report_kind}}` for the kind of report, `{{indication}}` for the indication, `{{goal}}` for the report goal, `{{nct}}` for the trial's NCT id, and `{{group_titles}}` for the titles of the worker groups.